# Questions and answers: taking a Claude Managed Agents prototype further

These answers apply to Claude Managed Agents, which is in beta.

**Can our agent definitions live in a repository?**
Yes. The `ant` CLI offers `ant apply`, which treats agents, environments and skills as files under version control and uses `claude-lock.json` to record IDs. The same CLI drives the API from a shell, with `--transform` and with `@file` inlining.

**One agent is doing too many jobs. How do we bring in subagents?**
Add a `multiagent` setting to the agent, which is the stored configuration that sessions reference. Its shape is `multiagent: {type: "multiagent_20261001", subagents: {...}, workflows: {type: "enabled"}}`, where the braces with dots hold your subagents. Include the system-prompt line for runs, which tells the agent when to start one. Your client should be ready for session threads and for cross-posted tool confirmations.

**How do we get the agent to iterate until the result is good?**
Define an outcome. Send a `user.define_outcome` event, and a grader checks the work against a rubric as the agent iterates. Follow the grading through the `span.outcome_evaluation_*` events.

**What starts the agent every Monday morning?**
A scheduled deployment, which runs an agent on a recurring cron schedule. The feature includes deployment runs, pausing, auto-pause and deployment budgets.

**The tools need to execute on our machines. Is that supported?**
A self-hosted sandbox does this, in your own infrastructure or VPC. Configure the environment with `config:{type:"self_hosted"}`, supply `ANTHROPIC_ENVIRONMENT_KEY`, and start a worker using either `ant beta:worker poll` or `EnvironmentWorker.run()`.